**Decision Guide: Matching a Task to a Claude 3 Tool Use Pattern**

Tool use, which Anthropic released to general availability for Claude 3 models on May 30, 2024, follows one basic pattern. The developer defines a toolset and writes the request in natural language, and Claude picks the appropriate tool and, when appropriate, executes the matching action. Anthropic's announcement paired five use cases with examples, and those pairs can help place a project.

**If the input is unstructured text**, the use case is structured data extraction. Anthropic's example was pulling names, dates, and amounts from invoices to reduce manual data entry.

**If people state what they want in plain words**, the use case is converting natural language requests into structured API calls. Teams can then self-serve common actions such as "cancel subscription" with simple commands.

**If the answer is held elsewhere**, Claude can search databases or use web APIs, as in a support chatbot answering customer inquiries.

**If the job is simple**, it can be automated through software APIs. Anthropic cited saving time and minimizing errors in data entry or file management.

**If the job breaks into granular tasks**, multiple fast Claude subagents can be orchestrated. The example was automatically finding the optimal meeting time based on attendee availability.

A second decision concerns who chooses the tool. Forced tool use, included in the same release, lets the developer specify which tools Claude should use. The alternative is to leave that choice with Claude. Anthropic said that this control helps create more targeted and efficient applications.